**Surely `plugin_installation_preference_updated` catches every change in who can use a plugin? That's the only event our Claude Enterprise access report reads.**

It misses changes that come from a marketplace default. On the Compliance API Activity Feed, `plugin_installation_preference_updated` fires when a plugin's own installation setting (who can use that plugin) is set or removed.

A marketplace also has a default installation setting, which its plugins can inherit. Changing that default produces a single `marketplace_updated` event and no per-plugin events, even though the organization-wide value shifts for each plugin that inherits it.

Have your report handle `marketplace_updated` as well. The same event also fires when an administrator or owner starts a synchronization in claude.ai, so check the current settings through the Plugins API before you assume that access changed.